There is no self-service way to reverse this step on Claude Platform, and an organization that wants it undone must reach its Anthropic account team. The step enables the Compliance API for the organization while leaving every workspace without the feature until it is turned on there separately. It is the act of getting access to Enterprise Frontier Safeguards (EFS), which is in beta.